**Lazy parsing of streamed tool input in the Foundry SDK**

During streaming, a tool's JSON input can be partial, meaning not yet complete. Parsing that partial input lazily, rather than eagerly, was the streaming change that Anthropic shipped for its TypeScript Foundry SDK on 2026-06-18. The release that carried it was 0.4.0, whose notes filed it under the stream scope as "lazily parse partial tool json input".